**Questions and Answers: Courtroom5 and Court Deadlines**

*What is Courtroom5?*
Courtroom5 is a plugin that offers civil legal guidance for self-represented litigants, who are people handling a civil case without a lawyer.

*Where is it found?*
It has a listing in the Claude marketplace on claude.com, and it can be added to Claude from that listing.

*How many litigants go without a lawyer?*
The Courtroom5 listing puts the share at 80%. In its words, Courtroom5 "provides legal guidance to the 80% of civil litigants who appear in court without an attorney."

*Which Courtroom5 tool handles deadlines?*
That tool is `deadline_calculator`. According to the listing, it returns precise procedural deadlines, meaning the time limits set by court procedure.

*Does the tool return only dates?*
No. The listing says `deadline_calculator` also returns miss-consequences, that is, the consequences of missing a deadline. A self-represented litigant gets both the deadline and what follows from failing to meet it.

*Is the answer the same everywhere?*
The results of `deadline_calculator` are given by state and court level. The deadlines and consequences that it returns are therefore tied to the state where the case sits and to the level of court hearing it.